Finding an existing survey and reading its contents from Claude involves three levels: the survey, its pages and its questions. At the question level the tools are `get_question`, `get_questions` and `get_question_types`. Pages have `get_page` and `get_pages`, and whole surveys have `search_surveys` and `get_survey`. This set of lookup tools, together with a separate `get_server_info` tool, is part of the SurveyMonkey plugin in the Claude marketplace.